**The `permissions` key in Claude Code settings**

`permissions` in a Claude Code settings file holds rules, and each entry names a tool and what it may do. Placed in `~/.claude/settings.json`, the example below has two `allow` rules that let Claude Code run the lint and test commands without asking, and two `deny` rules that stop it reading `.env` files:

```json
{
  "permissions": {
    "allow": [
      "Bash(npm run lint)",
      "Bash(npm run test *)"
    ],
    "deny": [
      "Read(./.env)",
      "Read(./.env.*)"
    ]
  }
}
```